A readable thinking summary is one of the behaviors available through the `display` field on the Claude API thinking configuration. It gives the user something to read about the model's thinking and suits a chat UI. Its timing depends on the model: on some models the summary arrives only when thinking ends, and then it fills none of the wait. Measuring the time until the user first sees anything shows whether it helps on the model in use.